# Migration checklist: moving a synchronous job into batches

A job that calls the Messages API one request at a time can move to the Message Batches API when nobody is waiting for an immediate answer. A batch is a set of Messages requests submitted together and processed asynchronously. Work through these items before switching.

1. **Strip unsupported parameters.** Batches accept nearly every Messages API feature, most beta features included. The exceptions are `stream`, `speed`, `fallbacks`, `server_timeout_minutes` and `max_tokens: 0`. Async tools are also unavailable, so a request that depends on them needs rework.

2. **Test one request first.** Send a single request of the planned shape through the Messages API as a dry run. This helps avoid validation errors before the same shape is repeated thousands of times.

3. **Revise the cost estimate.** Batch usage is billed at half of standard API prices. The 50 percent discount covers input tokens, output tokens and any special tokens.

4. **Lower your caching assumptions.** Prompt caching, which reuses content marked with `cache_control` across requests, works in batches. Hits are best effort, because the requests run asynchronously and can be processed concurrently and in any order.

5. **Check the right rate limits.** The Message Batches API has limits of its own: one kind counts HTTP requests, and another counts requests awaiting processing. Batch traffic does not affect your Messages API rate limits.

6. **Add the operational pieces.** Poll the batch status regularly, write retry logic for requests that fail, and divide a very large dataset into several batches so that each stays manageable.